**`ant beta:sessions create` with a dream's output store**

`ant beta:sessions create` starts a Claude Managed Agents session, and its `--resource` flag attaches a memory store. The "Agents that remember" workshop passes `$MEM_OUT`, the store written by Dreaming, with its existing agent and environment IDs. It then sends a `user.message` event and tails the replies.

```bash
SES_E=$(ant beta:sessions create --agent "$AGENT" --environment-id "$ENV" \
  --title "Post-dreaming recall" \
  --resource "{\"type\":\"memory_store\",\"memory_store_id\":\"$MEM_OUT\"}" \
  --format json | jq -r .id)

ant beta:sessions:events send --session-id "$SES_E" \
  --event '{"type":"user.message","content":[{"type":"text","text":"Give me a recap: which sessions have I attended, what resources do I have links for, and what follow-ups did I flag?"}]}'

ant beta:sessions:events stream --session-id "$SES_E" --max-items -1 --format pretty
```